An airline crew-scheduling helper needs to shrink long planning chats without making dispatchers wait, and its developer asks for a checklist to code against. Background compaction on the Claude API, a beta under the `compact-2026-09-04` header on select models, lets Claude summarize history while the chat goes on. It has four steps:

1. Send the compaction request with the current history, and note how many messages it contained.
2. Continue the conversation on the full history, appending each turn. Edit nothing already there, and start no second compaction request until this one is swapped in or has failed.
3. When a response returns with `stop_reason` `"compaction"`, remove exactly the sent messages from the front and put the returned message in their place. Later turns stay behind it.
4. Use the swapped history on the first request after the block arrives, which keeps thinking produced in the meantime valid.